**Which call fetches the funding rounds in the S&P Global funding-digest skill, and what does it do when a company I know has been active returns nothing?**

The funding-digest skill pulls rounds for the companies in its universe with this call:

```
get_rounds_of_funding_from_identifiers(
    identifiers=[batch],
    role="company_raising_funds",
    start_date="YYYY-MM-DD",
    end_date="YYYY-MM-DD"
)
```

An empty result is not accepted at face value. For any company expected to have activity, the skill has Claude retry with the legal entity name or an alternate identifier. The company is logged as "no data" only after the fallbacks are exhausted.